**Q: I already turned Chat and Cowork unified off for our contractors' custom role. When I enable it organization-wide in Claude Enterprise, that role stays excluded automatically, doesn't it?**

Not if the role is eligible. When an Owner or Primary Owner turns on Chat and Cowork unified, a list of custom roles opens with every eligible role already selected, including roles where the setting was turned off. A role is eligible when it has both Chat and code execution selected. To keep your contractors out, clear their role in that list before you confirm, and do the same for any other role that shouldn't have it.

Roles without Chat or code execution are grayed out and not selected.